**Why raw stream output in Python does not open with text**

A developer who prints each event from a streamed Claude request in the Python SDK finds that Claude's words are not the first thing shown.

```python
stream = client.messages.create(
    model=model,
    max_tokens=1000,
    messages=messages,
    stream=True
)

for event in stream:
    print(event)
```

The output opens with an event announcing the new message, followed by one announcing a new block of content, and the generated text comes in later events. In the printed output those two opening events are labeled `RawMessageStartEvent` and then `RawContentBlockStartEvent`.